Back-to-school week is the busiest stretch for a homework-help app, and its developer wants a day-by-day tally for September 1 through 7, 2026, separated by Claude model.

One usage query to the Usage and Cost Analytics API (in beta) does it. In Python, with the key in `ANTHROPIC_API_KEY`:

```python
client = anthropic.Anthropic()

rows = client.beta.organization.analytics.usage.list(
    starting_at="2026-09-01T00:00:00Z",
    ending_at="2026-09-08T00:00:00Z",
    time_bucket_width="1d",
    group_by=["model"],
    limit=10,
)

for row in rows:
    print(f"{row.starting_at} {row.group.model}: {row.usage.total_tokens}")
```

The range from midnight UTC on September 1 to midnight on September 8 covers the first week of the month. `time_bucket_width="1d"` splits it into days and `group_by=["model"]` splits it by model, giving one row for each model and day that has usage. Rows come back with the largest `total_tokens` first, not in calendar order, and `limit` sets only the page size.